Who issues the credential when a workload federates to the Claude API, and how long does it last? The issuer is the identity provider that the developer already controls or uses, such as SPIRE, Okta or a self-managed Kubernetes cluster. The credential is an identity token, and its lifetime is short. The Claude Platform feature built around this arrangement is Workload Identity Federation, abbreviated WIF. Its core concepts are service accounts, federation issuers and federation rules.